The operations lead at a construction firm wants site crews and office staff to meet on their phones inside the company's own app, with the firm's look and logo, and to trade messages and show their work while they talk. The Zoom plugin for Claude, kept at `partner-built/zoom-plugin` in Anthropic's knowledge-work-plugins repository, describes this pattern in its Video SDK Flutter guide as the "custom mobile collaboration room." In that scenario, teams join named sessions in a branded Flutter UI, which covers the wish for the firm's own look. For the collaboration itself, the guide points to three tools: chat, the command channel and share helpers. A developer following it would give each crew a named session to join, build the screens in Flutter with the firm's branding, and add those three tools.